"Claude wants to use your browser" is the title of an install prompt in Claude Code. It appears when Claude needs your browser for a task and Claude Code doesn't detect the Claude in Chrome extension. There are three choices. **Install extension** begins the setup. **Not now** continues the task without browser tools, and Claude Code can ask again in a later session. **Don't ask again** stops the install prompt in future sessions. Certain organization-managed MCP settings cause Claude Code to skip the prompt.